**Seeing the approach before any work begins**

Aisha has inherited an old booking system and needs to move its date handling to a new library. She wants Claude Code to study the code and tell her what it intends to change, and she wants to sign off before the work starts.

Plan mode fits this. It is one of Claude Code's permission modes, the settings that define a session's baseline approval behavior, and its value is `plan`. In plan mode Claude researches and proposes changes. It can read files, search, and run exploration commands, and it then presents a plan for approval before starting the work.

Aisha cycles to plan mode with `Shift+Tab` in the CLI, or picks it from the mode selector in VS Code, Desktop, or claude.ai. She describes the migration, lets Claude explore, and reviews the plan it presents.